**Memory stores aren't frozen at `paused`**

A memory store can still receive writes after you pause an agent on a self-hosted Claude Managed Agents server. The worker's token remains able to write for up to an hour, and reaching the `paused` status doesn't cut that short. The response has two parts: carry out all the steps for stopping the sandbox, and audit the memory changes to see what was written.